When Claude Fable 5 finishes a task but spends more time on it than the work needed, or when you want faster back-and-forth with the model, there is room to trade some intelligence for latency and cost. Results at the reduced levels still hold up, frequently surpassing the `xhigh` performance of earlier models. The change to make is lowering the effort setting.